Two people have been nominated to lead the Model Context Protocol (MCP) Governance Working Group, and a member facilitating the discussion has started sketching a ballot. He assumes that the winner takes the seat as soon as the votes are counted.

The group's charter describes a different order. Leads are selected by working group consensus, using the standard decision-making process: lazy consensus comes first, and a formal vote is the fallback. His ballot is therefore the second resort, not the starting point.

The group's choice is also not the final step. Core Maintainers ratify it as a charter amendment. The reason is structural: the Leadership table that names the Leads is part of the charter, so changing a name in it amends the charter. He should plan for the group's selection followed by Core Maintainer ratification.